No wildcard can cover a family of subdomains when you choose the hosts that self-hosted Claude Managed Agents sandboxes reach through the egress gateway, `cma-egress`. Spell out every public hostname exactly. Before you enable the gateway, go through what your agents' commands fetch and note each host that they download from, because the gateway connects to listed hosts only. Those names go in the server setting `egress.allowed_hostnames`.